When an organization wants to change the Claude Tag settings stored for one of its connected Slack workspaces, such as `enabled` or `instructions`, it sends a POST request to the Claude API. The path is `/v1/organizations/claude_tag/slack_workspaces/{id}`, with the workspace's `slws_` identifier in place of `{id}`. This beta operation is named Update Slack Workspace, and it uses the POST method even though it modifies only the settings named in the request.